**Q: What does the JSON look like for declaring a custom tool on a Managed Agents agent?**

In Claude Managed Agents (beta), a custom tool is one your own code runs, and you declare it as an entry in the agent's `tools`. This order lookup tool shows the four fields `type`, `name`, `description` and `input_schema`:

```json
{
  "type": "custom",
  "name": "get_order_status",
  "description": "Look up an order in the internal fulfillment system by order ID.",
  "input_schema": {
    "type": "object",
    "properties": {
      "order_id": { "type": "string", "description": "The order ID" }
    },
    "required": ["order_id"]
  }
}
```

The `type` is `"custom"`. The `input_schema` here describes an object with a single required string, `order_id`. If a self-hosted sandbox worker will serve the tool, register the implementation there under the same name, `get_order_status`.